**From a roster spreadsheet to a Claude Enterprise group**

A manager sends a roster for a new support team and asks for a matching group in Claude Enterprise (claude.ai). Some rows have a user ID, and others have only an email address because the person has not joined. The Admin API treats those rows differently, as this Python SDK script shows.

```python
client = anthropic.Anthropic()

joined = ["user_01AbCdEfGhIjKlMnOpQrSt"]
not_joined = ["newhire@example.com"]

group = client.beta.organization.rbac_groups.create(name="Support")

for user_id in joined:
    client.beta.organization.rbac_groups.members.add(group.id, user_id=user_id)

for email in not_joined:
    client.organization.invites.create(
        email=email, role="user", rbac_group_ids=[group.id]
    )
```

The `create` call accepts a `name` between 1 and 255 characters. What comes back has `source_type: "direct"`, an empty role list and no members. Updating the group afterward can alter `name` only, which means that endpoint offers no way to attach a role.

The first loop handles existing staff. `create` and `members.add` both require `write:rbac_groups` on the Enterprise Admin API key. An ID that belongs to none of the enterprise's organizations returns 404. Remove duplicate rows first, because adding a person who is already in the group returns 400. That status also comes back when the target is a `scim` group, whose membership the identity provider manages, which matters if the script is later pointed at an existing group.

The second loop handles newcomers. Groups listed in `rbac_group_ids` are assigned when the person accepts the invite. Creating an invite requires `write:members`, and a non-empty `rbac_group_ids` requires `write:rbac_groups` on top of it. Organizations whose identity provider provisions users automatically (JIT or SCIM) cannot create invites through the API.